**Q: We're rebuilding from scratch with changed behavior. Am I right that this is the hardest kind of modernization to verify?**

According to Anthropic's guide "How to prepare for AI-driven code modernization projects" (September 2026), yes. It calls this a reimagine modernization, and its certificate (the conditions every change must meet) is anchored in a behavioral spec. A spec is less objective than an existing system to diff against, so more model judgment is involved, which can make outcomes more variable. The certificate therefore leans on tests written from the spec, independent adversarial reviews by Claude that check each change against the spec, and differential checks where the new system keeps the old one's behavior. Expect to revise the certificate as the spec is clarified, since gaps in the spec show up there first.